A media company uses Claude in two ways: editors work in Claude Enterprise, and engineers build on Claude Platform. The operations lead checks each one separately and wants both sets of logs where his on-call staff already look, which is Sumo Logic.

Sumo Logic's integration with the Claude Compliance API covers both products. It brings Claude Enterprise activity logs and Claude Platform activity logs into the Sumo Logic Intelligence Operations Platform for real-time monitoring and automated detection, investigation, and response. Enterprise activity events cover user logins, admin actions, and configuration changes. Platform events include member and workspace changes, API key creation, and file downloads. Prompts and model responses are not available through the Compliance API for Claude Platform.

On the Enterprise side, the Primary Owner enables the API in Organization settings > API, and an access key is created there. The Sumo Logic setup guide covers the connection.